**One request per file, just to read a marking**

A hotel group's internal dashboard lists the attachments in each claude.ai chat with their Microsoft classification. Its developer fetches a chat's messages and then makes a further request for every attachment, and the page loads slowly.

The extra requests may be unnecessary. The Compliance API can return Microsoft Purview sensitivity labels, which are in beta for Claude Enterprise organizations, in three places:

- Get file metadata, for files in chats
- The `files` entries of Get chat messages
- The `claude_file_uploaded`, `claude_project_file_uploaded`, and `claude_project_document_uploaded` activities in the Activity Feed

Since the dashboard already calls Get chat messages, it can read `purview_sensitivity_labels` from each `files` entry. Get file metadata suits a lookup of a single chat file by ID. For project files, the field is always absent or `null` in metadata and messages, so check the Activity Feed.